**We set up our chart of accounts one way, but our cost basis mode on Tres Finance works another way. What will the ERP rule skill suggest?**

The tres-erp-rule-suggestions skill, part of the TRES Finance plugin for Claude Code, has a standing instruction for this mismatch. Cost basis mode shapes how inventory rules are conditioned: in `by_asset` mode by asset class, in `by_wallet` mode by wallet. When an organization's chart of accounts (CoA) structure doesn't line up with that mode, the skill tells Claude to always present the option of changing the cost basis strategy to match the CoA already in place. The skill says this route is often the cleanest path. It is listed among the skill's lessons learned, which Claude is told to apply proactively, before the user runs into the problem.